The `Stop` hook of the sample `code-quality` plugin, the standard example in plugin-dev's plugin-structure skill (anthropics/claude-plugins-official), is a command hook. It uses the matcher `".*"` and a timeout of 45, and it runs the plugin's `validate-commit.sh` script through `${CLAUDE_PLUGIN_ROOT}`, the portable path reference to the plugin's files.

```json
{
  "matcher": ".*",
  "hooks": [
    {
      "type": "command",
      "command": "bash ${CLAUDE_PLUGIN_ROOT}/hooks/scripts/validate-commit.sh",
      "timeout": 45
    }
  ]
}
```